**Case study: auditing a mixed tool list for sample calls**

A developer maintains a Claude API travel assistant and wants to add tool use examples. These are sample inputs, placed in a tool definition's `input_examples` field, that show Claude which formats to use, when to include optional parameters and how to arrange nested inputs. She goes through her `tools` array one entry at a time.

**`get_weather`, a user-defined tool.** It is eligible, since the field works on user-defined tools and on Anthropic-defined client tools. The tool requires `location` and leaves `unit` optional, so she adds one sample with the unit and one without:

```json
"input_examples": [{"location": "San Francisco, CA", "unit": "fahrenheit"}, {"location": "New York, NY"}]
```

Each sample holds a few flat values and adds about 100 prompt tokens, for roughly 200 in total.

**`book_itinerary`, a user-defined tool with nested objects.** This one is eligible too. A sample with nested objects costs about 200 prompt tokens, so her three drafts would add around 600. She keeps the two that differ most in structure, at around 400.

**A server tool.** She skips it, because `input_examples` does not work on server tools.

**The browser use toolset.** She skips this as well. Neither the browser use toolset nor the computer use toolset supports the field.

Her last question is whether the request needs a flag. It does not. The MCP connector requires a beta flag and `client.beta.messages.create(...)`, but `input_examples` is a plain field on a normal `tools` entry and needs no beta header or beta namespace. The audit adds about 600 prompt tokens to the request.